**Q: How does the Kubernetes skill in the enterprise-devops sample lock down pods and limit which ones can talk to each other?**

The Kubernetes Operations skill in the plugin-dev plugin's advanced plugin example (`anthropics/claude-plugins-official`) advises running as a non-root user, using a read-only root filesystem and dropping unnecessary capabilities, all set in a security context:

```yaml
securityContext:
  runAsNonRoot: true
  runAsUser: 1000
  readOnlyRootFilesystem: true
  capabilities:
    drop:
      - ALL
```

To restrict pod communication it uses a NetworkPolicy. This sample allows ingress to `app: api` pods from `app: frontend` pods:

```yaml
apiVersion: networking.k8s.io/v1
kind: NetworkPolicy
metadata:
  name: api-allow
spec:
  podSelector:
    matchLabels:
      app: api
  ingress:
    - from:
      - podSelector:
          matchLabels:
            app: frontend
```